**Unrelated lines in a citation are expected**

A tester notices rate-limit numbers in the evidence for a sentence that discusses nothing except API keys. The cause is how the content was packed: authentication and rate limits were sent as a single text block in a `search_result` block, and the Claude Messages API returns cited blocks whole. Models such as `claude-opus-5-6` do not cite a fragment of a block. Treat the `cited_text` field of a `search_result_location` citation as the full passage containing the support, and expect that some of it may go beyond the claim.